Three platforms mean three access routes. With Claude Models on Google Cloud (Google managed), the Anthropic account team provides access. With Amazon Bedrock, access comes from AWS. With Claude Platform, it runs through the Claude Console's Programs page. A company planning to extend the offering to its own customers takes a separate path from one adopting it internally. These routes lead to Enterprise Frontier Safeguards (EFS), Anthropic's beta Zero Data Retention offering for eligible organizations.